Sample selections, testing workpapers and control assessments for SOX (Sarbanes-Oxley) compliance testing come from the `/sox-testing` command in the Finance & Accounting plugin that Anthropic publishes. A breakdown of variances into their drivers, explained in narrative form and accompanied by waterfall analysis, is what `/variance-analysis` delivers. For a profit and loss statement (P&L) that compares one period with another and includes variance analysis, the plugin's command is `/income-statement`.